Paying the standard token rate on Claude 4.6 and later models means letting Claude Platform route the request globally instead of restricting it to the US, which costs 1.1x. Leaving the geo off a Claude API request uses the workspace's `default_inference_geo`, so omission leads to global routing only when that default is `"global"`. To ask for standard-priced global routing explicitly, in a workspace whose allowed geos include it, send `inference_geo: "global"`.